**The advisor tool (experimental)**

The advisor tool is an experimental feature of the computer-use-best-practices quickstart in Anthropic's claude-quickstarts repository. It lets the executor model, the one carrying out the task, consult a more capable advisor model (Opus by default) for strategic guidance mid-generation. It is enabled in `config.toml`:

```toml
enable_advisor_tool = true
```

or with the environment variable `CU_ENABLE_ADVISOR_TOOL=true`. The README says this is not a general recommendation, and that developers should try it on their own workload to see whether the quality gain justifies the extra cost and latency.